A motion designer has seen automated ad versions start well and then wander, with the product looking different in later versions and text landing in the wrong place. She asks which model Runway trusts for this job. Runway Ads, Runway's agent for creating, publishing and measuring ads, defaults to Claude Opus 5.5 because ad work juggles brand rules, product fidelity, exact sizes, safe zones and a real budget all at once. "Opus stands out in motion work," said Anthony Maggio, Runway's Chief Product Officer. "Timing, typography and layout all have to be exact, and Opus gets them right more reliably." Anthropic's case study adds that Opus 5.5 keeps the product, look and each platform's specs consistent across every variant instead of drifting after the first few.